For Claude to search for people, or to list the teams and channels of a member, through the Microsoft 365 connector in Claude for Government, Claude Desktop has to be version 1.32885.1 or newer. The matching permissions joined the connector's **Read access** list under Config > Integrations in release 2026.09.30.1. Their names are `People.Read`, `Team.ReadBasic.All` and `Channel.ReadBasic.All`.